Back from two weeks at a trade fair, Yuki, a product marketer, asks Claude to catch her up on work conversations in Microsoft Teams. Claude lists her chats and her team's channels but can't read what was posted in the launch channel.

The read-only Teams tools in the Microsoft 365 connector for Claude depend on different Microsoft Graph permissions:

- `chat_message_search` searches chat and channel messages: `Chat.Read`, `ChannelMessage.Read.All`
- `teams_list_chats` lists the user's chats: `Chat.Read`
- `teams_list_teams` lists the teams the user belongs to: `Team.ReadBasic.All`
- `teams_list_channels` lists a team's channels: `Channel.ReadBasic.All`
- `teams_list_channel_messages` reads messages in a channel: `ChannelMessage.Read.All`

Listing channels needs only `Channel.ReadBasic.All`, while reading their messages needs `ChannelMessage.Read.All`. Administrators can revoke permissions selectively in the Microsoft Entra Admin Center, so that second permission is the one for Yuki's administrator to check.